An organization on a Claude Enterprise plan can control a team's monthly spending in two ways. Giving every member of the group the same individual monthly cap is the job of the group spend limit, which counts each person separately. One monthly amount that the whole team shares, in addition to each person's own limit, comes from a pooled group budget, a feature that is in beta for Enterprise organizations.